# Troubleshooting: extensions and plugins in managed Claude Desktop after the mid-2026 releases

**Symptom: `.dxt` or `.mcpb` extensions stopped loading after an update.**
These files are Desktop Extensions, and the managed key `isDesktopExtensionEnabled` controls them. In Claude Desktop v1.19367.0 (2026-07-07) its default changed from `true` to `false`. A deployment that had never set the key lost its extensions at that update, because they no longer loaded unless explicitly enabled. The fix is to set `isDesktopExtensionEnabled` to `true` in the managed configuration.

**Symptom: `disableDefaultPlugins` is in the profile and changes nothing.**
Claude Desktop v1.18286.0 (2026-07-02) removed that key. The outcome depends on the deployment type: third-party deployments always skip the default plugin marketplaces, and standard deployments always include them. The key had no remaining effect, so no value of it will add or remove those marketplaces.

**Symptom: the organization's own plugin marketplace does not appear for users.**
Admin-configured marketplaces use `allowedPluginMarketplaces`, a key of type `object[]` that arrived in v1.17377.1 (2026-06-30). The git URLs configured there appear under the Organization tab of the Directory, so check that tab first. Then check how the key was delivered. In v1.17377.1 it was MDM-only, meaning that it had to come from device management (plist or registry deployment) and was not settable through bootstrap JSON, the remote configuration that a bootstrap server delivers. Release v1.19367.0 (2026-07-07), which marked the key beta, made per-user delivery through the bootstrap server possible. A device on a release between those two needs the key from MDM.